**The /generate-schema command**

`/generate-schema` is a slash command in SearchFit SEO, a free search engine optimization plugin for Claude Code. It produces structured data in JSON-LD format, and the plugin's listing describes the output as ready to paste. The supported schema types named in the listing are Article, Product, FAQ and HowTo, followed by "and more," so those four are not the complete set.

```
/generate-schema
```